**Q: Both are AWS, so I've been treating bedrock-runtime and Claude Platform on AWS as interchangeable for mid-chat system instructions. Any gap?**

There are gaps in both directions for mid-conversation system messages. Amazon Bedrock (bedrock-runtime) lists 12 models: the ten on Claude Platform on AWS plus Claude Mythos 5.2 and Claude Mythos 5.1. However, it lists only the Messages API, where you append a `role: "system"` entry to `messages`, and only through InvokeModel, not Converse. Claude Platform on AWS lists no Mythos model, but it offers the feature in Managed Agents, through a `system.message` event, as well as in the Messages API. Between the two, a Claude Mythos 5.2 workload points to bedrock-runtime, and a Managed Agents session points to Claude Platform on AWS.